**The MCP setup instructions give only a URL**

Setup instructions written for Claude Desktop, Cursor, or another MCP (Model Context Protocol) client sometimes offer just an address such as `https://mcp.example.com/mcp`. That address tells you the server is remote. In Claude Code, an `https://` endpoint is added over the HTTP transport, with any required key passed as a header:

```bash
claude mcp add --transport http example https://mcp.example.com/mcp \
  --header "X-API-Key: your-key-here"
```

If the instructions call the endpoint SSE, which is deprecated, the same command works from v2.1.265 through an automatic fallback. Older versions need `claude mcp add --transport sse <name> <url>`.